**Q: I know the 4D Framework pretty well myself, but standing in front of a whole staff is a different thing. Does the trainer course deal with the live-room side of it?**

It does. AI Fluency for pK-12 Train the Trainer on Claude Academy explores how to bring the 4D Framework (Delegation, Description, Discernment, and Diligence) to a room full of teachers. The ground it covers runs from opening an honest conversation about AI to committing to a real task. For someone who already knows the framework, that focus on facilitating for other educators is the step from learner to trainer.